Consider an agent asked to list every Markdown file in a project and then find each mention of an old product name. The first step is a match of files against a glob pattern, and the second is a text search with a regular expression. Claude Managed Agents, which is in beta, has a built-in tool for each step: quick file matching is `glob`, and regex text search is `grep`. Searching the web is a separate tool, `web_search`, which Amazon Bedrock lacks.